**Worked Example: Reviewing a Day of Glucose with Levels in Claude**

Consider a person who wears a continuous glucose monitor and uses Levels, a service that connects that monitor with food logs and lab results. Levels' marketplace listing states the aim as showing people how their choices affect their metabolic health. This person has added the Levels connector to Claude.

*First request:* "For lunch I had a turkey sandwich and an apple. Log it." A described meal is enough, because Levels identifies the foods and macros from the description.

*Second request:* "Breakfast was the same as Monday's. Log that one again." The connector supports logging a past meal a second time, item for item.

*Third request:* "Show today's stats and any glucose spikes." Daily stats, glucose readings and spikes are all viewable through the connector, as are Zones, check-ins, and meals and other Logs (Levels' term for recorded entries).

*Fourth request:* "What is my trend over the last nine months?" That period falls inside the limit, since long-range trends reach up to 12 months. A two-year trend would exceed it.

For glucose and related data, the connector's tool list includes `get_glucose_readings`, `get_glucose_spikes`, `get_glucose_summary`, `get_day_stats`, `get_trends` and `get_zones`.